An engineering lead is estimating how long it will take to bring a new AI model into her product, and she looks for accounts from companies that have done it. Legora, a small European legal technology company, reported a fast start with Claude, along with the reason. "We are very familiar with AI implementation, so we were up and running with Claude in no time at all," CEO Max Junestrand said in Anthropic's customer story. The condition matters for her estimate: Junestrand tied the speed to Legora's existing familiarity with AI implementation, and the story likewise credits Legora's deep expertise in AI. It adds that the rapid deployment let Legora start enhancing its platform immediately and get new capabilities into lawyers' hands faster.